Testing and troubleshooting sometimes call for automating a browser. A developer working in Claude Code can give Claude that ability by connecting a Model Context Protocol (MCP) server, which is the mechanism Claude Code offers for going beyond Claude's built-in capabilities. Among the available servers, browser automation is what playwright-mcp provides.